Retrying is the reflex when a background job returns `invalid_grant`, and the team behind a genealogy research assistant is about to loop on it after archiving an old workspace mid-migration. Retrying would make things worse.

With Linked billing (beta, Claude API), customers' own access tokens run in the app's default workspace. If the earlier one is archived too soon, stop refreshing its customers at once:

| When | Has a refresh token | Has none |
| --- | --- | --- |
| Before a new default workspace is chosen | Refreshes get `invalid_grant` | Access token stops working within a few minutes |
| After one is chosen | A refresh ends the connection | Stays linked |

A retry loop left running would end connections once the new workspace is chosen. After choosing it, link again the customers who had refresh tokens and have the rest approve again.